A consultant at a small strategy firm has built a tool that drafts presentations for client meetings. Each time she edits its instructions, she flips through the new slides and guesses whether they improved. She wants a hands-on example of a more disciplined routine.

Anthropic's Code with Claude listing for a San Francisco session on eval-driven agent development describes one. An eval is a scored test of what an AI system produces, and the session builds its exercise around one. According to the listing, attendees do three things in 45 minutes. They wire up a Managed Agent that generates slide decks. They score that agent against SlidesBench. Then they iterate the prompt based on what fails. In that sequence, the failures found during scoring decide which prompt edits come next, which is the step the consultant currently handles by guessing.